Fetching a vendor's release notes and checking the installed kernel version are both steps in a patch-advisory bot built on the Claude API. Its developer notices that when Claude requests both at once, the reply comes back before any page has been fetched.

This is how the API treats a mixed group of parallel tool calls. `web_fetch` is a server tool, which Anthropic runs. The bot's `run_command` is a client tool, which the developer's code runs. When Claude calls both kinds in one group, the API does not run the server tool yet. It returns immediately with `stop_reason: "tool_use"` so that the client tool can go first.

The bot should execute `run_command` and send a user message holding only the `tool_result` block, with the same `tools` array. The API runs the deferred fetch once that request arrives.